Growth in successful traffic earns more room on the Claude API. The API takes an organization's highest per-minute token usage of a model in the recent past and allows usage up to one increment, called a step, above it each minute. A new peak therefore lifts the ceiling, until the ceiling meets the organization's rate limit and goes no higher. This moving ceiling of recent peak plus step is the ramp limit.